# Worked example: the `paper` colors mod in JavaScript

This example builds a Claude Code mod named `paper` that turns the Desktop app's Code tab cream in light mode and dark brown in dark mode. It needs Claude Code v2.1.324 or later in the Code tab.

The mod's home is `~/.claude/skills/paper/`. Its manifest goes in `.claude-plugin/plugin.json` and its hook configuration in `hooks/hooks.json`, both using the name `paper`.

The helper comes next. `makeColors` turns a handful of hex colors into a theme, and it ships in Claude's plugin-authoring skill. In a local Code tab session, enter `copy make-colors.js and make-colors.d.ts from your plugin-authoring skill into ~/.claude/skills/paper/hooks/`, then look in that directory to verify that both files are there.

Save the code as `hooks/register.js`:

```javascript
import { makeColors } from './make-colors.js'

const { theme } = makeColors({
  label: 'Paper',
  light: {
    gray: { anchors: { 'surface-0': '#efe6d3', 'text-primary': '#2a241d', 'text-muted': '#6a5f50' } },
  },
  dark: {
    gray: { anchors: { 'surface-0': '#1f1a15', 'text-primary': '#f0e7d7', 'text-muted': '#aca08d' } },
  },
})

export function register(on) {
  on('session.start', async ($, e, next) => {
    await $.theme.set({ colors: theme })
    return next(e)
  })
}
```

The call has three inputs: a `label`, a `light` object, and a `dark` object. Inside each mode, three anchors carry the colors. `surface-0` sets the background, `text-primary` the main text, and `text-muted` the faint text. Any replacement value has to be a six-digit hex color.

Building the theme changes nothing on screen. The `session.start` hook is what applies it, by handing the result to `$.theme.set` as `colors` and then returning `next(e)`.

To see the result, start a new local session in the Code tab, because Claude Code loads a mod under `~/.claude/skills/` when a session starts.